**Q: Some `wait` calls from Claude arrive with no `timeout_seconds`. Is that a bug, and how long should my code wait then?**

It isn't a bug. In async tools on the Claude Messages API, `timeout_seconds` is an optional input that Claude sets to limit one wait, and the API does nothing with it. Your application works out the limit for holding the call (leaving it unanswered): the smaller of `timeout_seconds` and the `max_wait_seconds` in your wait tool entry.

```json
{ "type": "wait_20261101", "name": "wait", "max_wait_seconds": 600 }
```

The API tells Claude that value but doesn't enforce it either. If you omit `max_wait_seconds` and Claude omits `timeout_seconds`, no limit exists at all, so consider setting one in your own code.